Interpreting commercial real estate and structured finance data the way the market does, and pointing back to Trepp's published perspective, are two things Trepp says an AI can do once it has the context behind the numbers. That context consists of research, market commentary and methodology from Trepp. It reaches the AI through the knowledge layer of TreppMCP, a connector listed on the Claude marketplace.